The fast mode page of Claude Platform, `https://platform.claude.com/docs/en/build-with-claude/fast-mode.md`, explains what the feature speeds up in terms of output tokens per second versus time to first token. It gives the pricing and the tokens that pricing applies to. It also lists supported models and which of them need a beta header, platform availability, access, the things fast mode can't be combined with, rate limits, the interaction with caching and the fallback pattern.